Sofia runs support operations at a software startup. Her team has just put the Claude Customer Support Agent quickstart (anthropics/claude-quickstarts) online through AWS Amplify, choosing to create a new service role along the way. Before anyone tests questions against the company's documents, she asks whether the app is allowed to talk to Amazon Bedrock, which the quickstart uses for knowledge retrieval.

When a new service role was created, one permissions step follows deployment:

1. Go to the deployments page and select the deployment just created.
2. Click "App settings".
3. Copy the Service role ARN.
4. Open the IAM (Identity and Access Management) console and find that role.
5. Attach the "AmazonBedrockFullAccess" policy to it.

The quickstart's README gives the purpose plainly: this ensures the Amplify app has the permissions it needs to interact with Amazon Bedrock.